**Planning table columns for course records**

Before importing Claude Academy progress into a warehouse, Annika, a database engineer, needs to know what each record holds.

The Claude API's List Academy Enrollments endpoint (`GET /v1/organizations/academy/enrollments`) responds with a `data` array of `BetaAcademyEnrollment` objects and a `next_page` token for pagination. Every enrollment has nine fields: `type` (`"academy_enrollment"`), `id`, `actor`, `badge_issued_at`, `course_id`, `course_title`, `created_at`, `status` and `updated_at`.

```json
{
  "data": [
    {
      "id": "acen_01HXYZABCDEFGH",
      "actor": {
        "email_address": "user@example.com",
        "type": "user_actor",
        "user_id": "user_01WxYzAbCdEfGhJkMnPqRsTu"
      },
      "badge_issued_at": "2026-12-08T18:04:10Z",
      "course_id": "acco_tk9do23ky8ac",
      "course_title": "Claude Code 101",
      "created_at": "2026-12-03T16:20:00Z",
      "status": {
        "type": "enrolled"
      },
      "type": "academy_enrollment",
      "updated_at": "2026-12-08T18:04:10Z"
    }
  ],
  "next_page": "next_page"
}
```

`actor` and `status` are nested objects, while `badge_issued_at`, `course_title` and `next_page` may be null. Access is restricted to Claude Enterprise organizations without HIPAA readiness enabled; Claude Platform (Claude Console) organizations are excluded.